# Worked Example: Tracing a Hardware Buddy Folder Push

This trace follows a folder that a user drops on the Hardware Buddy window of the Claude desktop app. Each message is one line of JSON sent over Bluetooth LE, and the device answers each desktop command with an ack.

**Step 1: the opening.** The desktop announces the transfer with a name and a total.

```
desktop:  {"cmd":"char_begin","name":"bufo","total":184320}
device:   {"ack":"char_begin","ok":true}
```

The value `bufo` can have two origins. By default `char_begin.name` is whatever the dropped folder is called. If the folder contains a `manifest.json` with a `"name"` field, that field wins, and the folder's own name is not used.

**Step 2: one file.** The desktop states the file's path and size, sends the data as base64 chunks and then marks the end.

```
desktop:  {"cmd":"file","path":"manifest.json","size":412}
device:   {"ack":"file","ok":true}
desktop:  {"cmd":"chunk","d":"<base64>"}
device:   {"ack":"chunk","ok":true,"n":<bytes_written_so_far>}
          ...repeat chunk until file is done...
desktop:  {"cmd":"file_end"}
device:   {"ack":"file_end","ok":true,"n":<final_size>}
```

The counter `n` means two different things in these acks. After a `chunk` it reports the bytes written so far, and after `file_end` it reports the final size of the file.

**Step 3: the remaining files.** The same `file`, `chunk` and `file_end` sequence repeats for every other file being pushed.

**Step 4: the close.** With the last file finished, the desktop ends the push, and the device confirms.

```
desktop:  {"cmd":"char_end"}
device:   {"ack":"char_end","ok":true}
```